Someone at a public library's help chat asks to renew a parking permit. None of the catalogue, holds or room-booking functions relate to parking, and the developer expects an exception but gets an ordinary response. The chat runs `claude-sonnet-4-6` with the Claude API's tool search tool, which lets Claude search tool definitions and load only the matches. A search that runs and matches nothing returns this JSON:

```json
{
  "type": "tool_search_tool_result",
  "tool_use_id": "srvtoolu_01ABC123",
  "content": {
    "type": "tool_search_tool_search_result",
    "tool_references": []
  }
}
```

`tool_references` normally lists pointers to discovered tools, and an empty array means there were none. The API does not treat this as an error; a real execution failure uses the content type `tool_search_tool_result_error`. To learn which patron requests have no function behind them, the library can log empty arrays separately, and it should keep the block in the message history as is.